`CwdChanged` and `FileChanged` are two hook events added in Claude Code 2.1.83. A hook event is a point at which Claude Code, Anthropic's agentic coding tool for the terminal, fires the hooks configured for it. According to the changelog, this pair is meant for reactive environment management, and it gives direnv as an example of that use.